A team may keep one plugin inside its project and a shared plugin in the user's home directory, and want both active in the same agent session. The Claude Agent SDK supports this without merging the directories: each location gets a separate entry with type `"local"` and its own path. In Python, those entries go in the `plugins` list of `ClaudeAgentOptions`:

```python
from claude_agent_sdk import ClaudeAgentOptions

options = ClaudeAgentOptions(
    plugins=[
        {"type": "local", "path": "./my-plugin"},
        {"type": "local", "path": "/absolute/path/to/another-plugin"},
    ]
)
```

The home-directory plugin needs its full path written out, because the SDK leaves tilde paths unexpanded.